# Troubleshooting entry: "I hit an authentication error and couldn't finish this turn"

**Product:** Claude Tag, Claude in Slack

**Symptom.** Claude posts this in a thread:

> I hit an authentication error and couldn't finish this turn. This can be temporary (for example a GitHub rate limit) — mention me to retry in a few minutes. If it keeps happening, this session may lack access to a repository it needs, or its credentials or integration may need to be reconnected.

**Cause.** A request that Claude itself made failed an authentication check partway through the turn. Claude stopped there and kept the work it had already done. Usually the cause is temporary, a GitHub rate limit on the session's requests being one example. A message that repeats suggests that the session can't reach a repository it needs.

**What it doesn't indicate.** The notice isn't about a service that an admin connected. When a connected service's credential fails, Claude reports a tool error inside its reply. It also isn't a seat problem: a direct-message sender whose seat doesn't qualify for DMs sees "Your Claude account is connected, but it doesn't have access in this organization" instead.

**Resolution.**

1. Wait a few minutes, then have the requester mention Claude in the same thread. The session resumes where it stopped.
2. If every retry produces the message, check the channel's GitHub repository access: the repository grant, a fresh thread, and the GitHub App installation. Then start a new thread.
3. If access checks out and the message keeps coming back, contact Anthropic support at https://support.claude.com. Include the channel and the time it happened.